**Output shape examples, with a backstop and an early exit**

An output example shows Claude the shape that a reply should take, and on the Claude API it is the lead lever against long visible responses. Two controls support it. `max_tokens` serves as a backstop behind the example. A stop-sequence sentinel, a marker string used as a stop sequence, provides early exits so that a response can end as soon as there is nothing more to say.